**Q: I heard that most of Cyera's staff use Claude every week and that the reps write outreach with something modeled on their best people. Did I get that right?**

Yes. According to Anthropic's article "Building an AI-native revenue organization," dated September 15, 2026, 88% of Cyera's roughly 1,500 employees used Claude weekly. The company's BDRs (business development representatives) drafted outreach with a skill that had been built using the best work of Cyera's top performers. Anthropic described the result as "a quality improvement as much as a time saving." The 88% figure refers to Cyera's employees overall, whereas the outreach skill was described as something the BDRs used.